**Can I repoint my federation rules to a new issuer before archiving the old one?**

*We're moving to a different identity provider for workload identity federation on the Claude API. My plan was to edit each federation rule to use the new issuer and then archive the old issuer. Does that work?*

The edit step isn't possible, because a federation rule's issuer cannot be changed. Before archiving the old issuer, an administrator must either archive the live (non-archived) rules that reference it or recreate those rules against another issuer. The beta endpoint `POST /v1/organizations/federation_issuers/{federation_issuer_id}/archive` returns HTTP 400 as long as any live rule references the old issuer, so none can be left pointing at it when you make the call.